An office manager named Lucia was given Claude time by a vendor, who sent it to her work address. The Claude account she actually uses, with her gardening and travel chats, is tied to her personal email. She assumed she would have to ask the vendor to cancel and send it again, or start over with a new account.

Neither step is necessary. A Claude gift subscription can be redeemed by any Claude account, regardless of which email address received the gift. Lucia opens the gift email in her work inbox, clicks "Redeem your gift," signs in on the web with her personal Claude account, and confirms. She could also go to claude.ai/gift/redeem and enter the gift code there. Redemption works only on the web, not in the mobile app.